**From sign-off to Sustain in Anthropic's agent playbook**

Anthropic's forward deployed engineering (FDE) team uses a playbook of five phases and 13 steps to take a single enterprise agent from an idea to production. Abby Sticha described it in the article "How Anthropic's engineers turn ideas into AI agents," dated December 7, 2026. Phase 4, Go live, is where the go/no-go decision is made and sign-off is finalized.

The FDE team reports that two failure modes are still common in Phase 4. In the first, there is no single decision owner. Several stakeholders each hold part of the decision, and go/no-go stalls because none of them is able to make the call. In the second, operations are not ready: no owner has been named, no rollback trigger exists, and no team has been trained. In regulated settings, the governance documents may not reflect the new process either.

Phase 4 is also where earlier work on acceptance criteria pays off. Acceptance criteria are the bar that the agent must meet, and the playbook has teams design them in Phase 2. When they were agreed early and with the right stakeholders, the approvers at sign-off are "confirming a bar they set with evidence they asked for."

A signed-off agent moves into Phase 5, Sustain, whose purpose is to roll the agent out and keep it working. Sustain contains the last two steps of the playbook: step 12, Plan the rollout, and step 13, Maintain the agent. It differs from Phases 1 to 4 in that it does not end until the agent is retired.